**Q: I assume that with the Intuit Accountant Suite connector I have to open a new Claude chat for every client whose books I touch. Is that right?**

No, a separate chat isn't needed. The Intuit Accountant Suite connector, built for accounting and bookkeeping firms working on QuickBooks client books, lets you switch between clients within a single Claude conversation. When you switch, the same role-based access and control stays in place. Role-based access means that what you can reach and do follows the role you hold. The connector brings your firm permissions into Claude along with the client books, so you could reconcile an account for one client and then move to another client's reports in the same conversation.